The OAuth callback URL of a Zoom App can be looked up in Zoom Marketplace by opening the app and going to its OAuth allow list / redirect settings. So says the Zoom Apps SDK reference that ships with the partner-built Zoom plugin for Claude in the anthropics/knowledge-work-plugins repository. In the app's `.env` file, this callback URL is stored under a key that the reference marks as required, `ZOOM_APP_REDIRECT_URI`.